**`helm install cma kubernetes/chart` in a recovery reinstall**

`helm install` is the third of four commands that reinstall the self-hosted Claude Managed Agents sandbox chart on GKE:

```bash
kubectl -n cma delete sandboxtemplates,sandboxwarmpools --all
kubectl -n cma delete secret -l owner=helm,name=cma
helm install cma kubernetes/chart --namespace cma -f cma-values.yaml --wait
kubectl -n cma rollout restart deployment
```

The two deletions ahead of it clear the objects that Helm can't update and Helm's history. Work from the top directory of your server's release archive. Substitute the environment's own namespace, values files, `--set` options, and Helm release name, remembering that the release name also appears in `name=cma`.